Two identically named spans for a single Claude request are often not a bug. One is emitted by the Anthropic SDK in your application and the other by the Claude API, and they share a name. A different situation is another library tracing the SDK on top of the SDK's own OpenTelemetry tracing, which calls for disabling one of them. To identify which span came from the SDK and which from the API, compare their span kind or their `service.name`.